**We have an eval and several suspected causes of dropped thinking on Claude Mythos 5.2. How should we iterate on fixes so we know which ones help?**

With an eval in place, run the fixes as a hill-climb whose metric is the drop count. Drops come from preserved thinking, the Claude API check on models like Claude Mythos 5.2 under which rewriting an earlier turn can lose the reasoning after the edit (`drop_block`). Make one change per round, measure it, and then keep or revert it before starting the next. The Claude API skill's `hillclimb` subcommand is the loop to use for this, and it serves as the way to run the fixing step of the `preserved-thinking-migration` workflow once the project has an eval.